**Briefing: fast mode for Claude Opus 5.5 leaves research preview**

Anthropic announced in the claude.com changelog that fast mode, an API feature, has left research preview for Claude Opus 5.5. The entry is titled "Fast mode for Claude Opus 5.5 leaves research preview" and is filed under the API account type.

**Access.** API users no longer need to request access before using fast mode with Claude Opus 5.5. In the words of the announcement, "You can now use fast mode with Claude Opus 5.5 without asking for access."

**Rate limits.** Three usage tiers are named in the announcement: Start, Build, and Scale. Each of them gets a default fast mode rate limit for Claude Opus 5.5.

**Microsoft Foundry.** With the same change, fast mode for Claude Opus 5.5 reached Claude in Microsoft Foundry. That availability carries a condition, because it covers deployments hosted on Azure.

**Identifiers in the illustration.** The image that accompanies the changelog entry has two pieces of code. One is a Python code card that sets this value on Opus 5.5:

```python
speed="fast"
```

The other is a JSON request body for Microsoft Foundry, which uses this identifier:

```
claude-opus-5-5-fast
```

A reader of the illustration therefore sees fast mode written in two ways: as a `speed` setting with the value `"fast"` in the Python example, and as a name ending in `-fast` in the Foundry example.